The Claude Code Migration Kit, a starter kit for language migrations with Claude Code, is set up by cloning it inside or adjacent to the repository being migrated:

```
git clone <kit> ./migration-kit
```

Before the kit's six migration steps begin, the user copies or `@`-imports the kit's `CLAUDE.md` into the target repo's `CLAUDE.md`. That file is the operating manual every session reads. Installing the kit's skill is optional:

```
cp -r migration-kit/skill ~/.claude/skills/code-migration
```

After copying it, the user replaces `[kit path]` inside the installed SKILL.md.